A forestry technician inherits a map stacked with sets of data: roads, stands, burn areas. He wants to see what is on it, check the fields in one set, copy another to a second map and remove an outdated one.

In Felt, a GIS platform for interactive maps, these sets are layers. The Felt Maps plugin on the Claude marketplace includes these layer tools:

```
get_map_layers
get_layer_properties
update_layer_properties
delete_layer
duplicate_layer_to_map
inspect_layer_columns
poll_layer_processing_status
```

By name, `get_map_layers` fits his first question and `inspect_layer_columns` fits the check on fields. Copying corresponds to `duplicate_layer_to_map`, and removal to `delete_layer`. The pair `get_layer_properties` and `update_layer_properties` is named for reading and changing a layer's properties, while `poll_layer_processing_status` is named for checking on a layer's processing.